**Should a Claude Code slash command take arguments or ask the user questions? I keep seeing it framed as one or the other.**

It can do both in the same command. The interactive-commands reference of the command-development skill, part of the plugin-dev plugin in anthropics/claude-plugins-official, recommends combining them and giving each a job. Arguments carry values the user already knows when typing the command, such as a project name. The AskUserQuestion tool, which presents the user with labeled options and a description for each, handles the complex choices that need explaining before someone can pick well. So a setup command might receive its project name as an argument and then pause to ask about everything that involves trade-offs.